# Worked example: following one claim through a Claude API agent's tools

The claims agent in the Claude Cookbook's Cost Optimization guide (August 9, 2026) offers Claude 12 tools, of which eight investigate and four record a verdict. The tools run client-side: the Python application passes each call that Claude makes to one function, `execute_tool(name, args)`, which picks a branch by tool name and returns a string. This walk-through takes claim `CLM-007`, which the guide's evaluation set labels SUPERVISOR.

**Stage 1: the standard investigation.** The system prompt requires four lookups on every claim, covering the record, the policy, the claim history and the fraud score. They correspond to `get_claim`, `get_policy`, `get_customer_history` and `check_fraud_signals`. Each returns JSON built with `json.dumps`. `get_customer_history` takes a `policyholder_id`, and the other three take a `claim_id`.

**Stage 2: the optional evidence.** The prompt allows the estimate, the photos and extra documents only if the decision depends on them. `lookup_repair_estimate` and `get_damage_photos` return plain text, and the photo tool answers "No photos on file." when it has none. `request_docs` asks the insured for more documentation. The eighth investigation tool, `calculate_payout`, returns JSON with the estimate, the deductible and the payout.

**Stage 3: the verdict.** The four closing tools are `approve_claim`, `deny_claim`, `route_to_supervisor` and `refer_to_siu`. The dispatcher looks nothing up for these and echoes the call instead:

```python
import json

TERMINAL = {"approve_claim": "APPROVE", "deny_claim": "DENY",
            "route_to_supervisor": "SUPERVISOR", "refer_to_siu": "FRAUD"}

def execute_tool(name, args):
    if name in TERMINAL:
        return json.dumps({"recorded": name, **args})
    ...  # investigation branches

execute_tool("route_to_supervisor",
             {"claim_id": "CLM-007", "reason": "Manual requires supervisor review"})
```

The `reason` text here is illustrative. The returned string contains `"recorded": "route_to_supervisor"` followed by the two arguments.